**Q: Which endpoint shows where a Claude Tag Bundle is attached in Slack?**

Use List Bundle Targets in Anthropic's beta Claude Tag API. A Bundle Target records that a Bundle is attached to a Slack channel or a Slack workspace.

```
GET /v1/organizations/claude_tag/bundles/{bundle_id}/targets
```

The response lists the Slack channels and Slack workspaces that the Bundle is attached to, ordered newest first by `created_at`. One limit matters if you treat the list as an inventory: it includes only channels and workspaces that the organization owns. When a Bundle is attached to anything else, no Bundle Target exists for that attachment, so it does not appear in the list.